**Q: I have two `TeammateIdle` hooks in Claude Code. I assumed that if either one blocks, the teammate always keeps working. Is a block final?**

It isn't. `TeammateIdle` hooks run when an agent team teammate is about to go idle, and a block (exit code 2, or `"decision": "block"`) normally keeps that teammate working. One output takes priority over a block, though:

```json
{"continue": false, "stopReason": "..."}
```

When any of your `TeammateIdle` hooks returns this, the teammate goes idle even if your other hook blocked. Claude Code puts the `stopReason` text in the teammate's transcript, so look there if a teammate stopped while one of your checks was trying to hold it.